**Knowing when a scripted tool loop is finished**

After every Claude API response, a loop that serves a model-written script has three options: answer tool calls, send another request, or end. The Python loop for programmatic tool calling in the November 2026 latency cookbook first adds the reply `m` to the conversation. If the reply held `tool_use` blocks, their `tool_result` blocks, collected in `results`, go back as the next user message. Without any, the loop exits unless `stop_reason` equals `"pause_turn"`, which triggers another pass.

```python
history.append({"role": "assistant", "content": m.content})
if results:
    history.append({"role": "user", "content": results})
elif m.stop_reason != "pause_turn":
    break
```